"The API took our schema without complaint, so the backup model must support it too," reasons a developer cataloguing pottery finds for an archaeology dig. Later a refusal reaches the field team with no second attempt.

Acceptance proves less than that. Under server-side fallback on the Claude API (beta header `server-side-fallback-2026-07-01`), the requested model can accept a schema that the API can't enforce on the fallback model, and such a request isn't rejected up front. The schema might contain a keyword that isn't part of JSON Schema. The request might also exceed the fallback model's schema limits, which are stricter on Claude 5.5 and earlier models.

When the requested model or a fallback model is later than Claude 5.5, the outcome can be a refusal with no further attempt, streaming or not. Check the schema against every model involved, and keep a handler for `stop_reason` `refusal`.